**Q: Building a task tracker on the TypeScript Claude Agent SDK. Is listening to assistant messages enough?**

No, handle two message types from `query()`. Assistant messages carry the `tool_use` blocks, such as `TaskCreate` and `TaskUpdate`. User messages with array content carry the `tool_result` blocks, which you process together with `message.tool_use_result`, where a new task's ID arrives.

```typescript
for await (const message of query({
  prompt,
  options: { maxTurns: 20, permissionMode: "acceptEdits", env: { ...process.env, CLAUDE_CODE_ENABLE_TODO_TOOLS: "1" } },
})) {
  if (message.type === "assistant") {
    for (const block of message.message.content) {
      if (block.type === "tool_use") handleToolUse(block);
    }
  }
  if (message.type === "user" && Array.isArray(message.message.content)) {
    for (const block of message.message.content) {
      if (block.type === "tool_result") handleToolResult(block, message.tool_use_result);
    }
  }
}
```

`handleToolUse` and `handleToolResult` are your own functions. Wrap the loop in `try`/`catch`, since a single-shot `query()` throws after yielding an error result.